**Following panelist role changes in an embedded Zoom webinar**

Roles in a Zoom webinar can move in two directions: an attendee may be invited to join the panelists, and a panelist may be demoted to attendee. A web app using the Zoom Meeting SDK learns of each through its own event, registered with `client.on(...)`. The Zoom plugin's Meeting SDK webinars reference in anthropics/knowledge-work-plugins names the demotion event `webinar-depromote` and the invitation event `webinar-invite`.

```javascript
client.on('webinar-depromote', (payload) => {
  // Demoted from panelist to attendee
});

client.on('webinar-invite', (payload) => {
  // Attendee invited to become panelist
});
```